Every night a hotel closes its books, and during that window the agent that updates room rates on booking websites must touch nothing. The developer has been pasting an `if` check into each method of the browser driver, the class that operates the browser.

One hook replaces those checks. The browser toolset, in beta in the Claude Python and TypeScript SDKs for models including `claude-sonnet-5-5`, accepts a `confirm` callable. Once it is passed, the SDK invokes it ahead of every call that is about to run. Returning `True` lets the call go ahead and `False` refuses it; TypeScript uses `true` and `false`.

```python
from anthropic.tools.browser import BetaConfirmContext

def confirm(context: BetaConfirmContext) -> bool:
    return not night_audit_running()  # your own check

browser = MyBrowser(backend, confirm=confirm)  # your driver class
```

If `confirm` is omitted, the SDK asks nothing before running calls.